**Q: Promoting a workspace developer to workspace admin with the Claude Admin API in Python. I copied my `add` call and renamed the method to `update`. Enough?**

Not quite, because the IDs trade places. `add` and `list` under `client.organization.workspaces.members` take the workspace ID as their first argument. `update` takes the user ID first, and the workspace moves to the `workspace_id` keyword:

```python
import anthropic

client = anthropic.Anthropic()

member = client.organization.workspaces.members.update(
    "user_01WxYzAbCdEfGhJkMnPqRsTu",
    workspace_id="wrkspc_01JwQvzr7rXLA5AGx3HKfFUJ",
    workspace_role="workspace_admin",
)
print(member.user_id, member.workspace_role)
```

The new role goes in `workspace_role`, here `workspace_admin`. In a Claude Console organization, this change sends an access token from `ANTHROPIC_AUTH_TOKEN`. Unset `ANTHROPIC_API_KEY` beforehand, since the SDK sends the key whenever both are set. Claude Enterprise organizations follow the User management samples for member changes.